Unpaid Intern, a plugin on the Claude marketplace, takes four kinds of input according to its listing: meeting transcripts, docs, tickets and email. The listing says the plugin turns these into a morning briefing, meeting prep, status updates, and follow-ups with owners and dates. All of that output is kept in plain files that the user owns.